**What decides where the daily-brief bot can post**

Every channel the bot has joined is a channel its token is able to write to, including the source channels it must join for reading. Only an instruction in the prompt (the run steps) confines the agent to posting the brief, and nothing else, in the destination channel. For this reason the README of Anthropic's daily-brief quickstart, built on Claude Managed Agents, recommends leaving the bot out of unneeded channels: the real boundary is channel membership rather than the Slack app's scopes.